A licensing manager reads in a competitor report that a rival is "ahead of" the drug his team is evaluating, and he wonders whether that means the rival works better.

In a map produced by the asset-comps workflow, kept in the anthropics/life-sciences GitHub repository, it doesn't. The synthesis phase reserves "ahead of" and "behind" the subject asset, meaning the drug the map is about, for development timing. The words say nothing about efficacy or safety. In the Main rivals table, the timing column places drugs on stage and stated milestones only.

To judge efficacy or safety, the manager should look at the figures themselves. Claude is told to give every efficacy and safety figure with its trial, population, line of therapy and comparator, so each number arrives with the context needed to see what it measured and against what.